A participant debugging a generated report script suspects that it reads the wrong rows for current stock and the wrong file for orders. The `weekly-report` skill in StockPilot, the Code with Claude 2026 workshop project in Anthropic's anthropics/cwc-workshops repository, lists the data sources to check against.

Stockouts and low stock come from the latest-date rows of `/mnt/user/data/stock_levels.csv`, joined with `/mnt/user/data/products.csv`. The script should therefore keep only the rows for the most recent date out of a file of about 67k rows.

Open purchase orders come from a different directory and a different format:

```
/mnt/user/sinks/purchase_orders.jsonl
```

The two CSV files sit under `/mnt/user/data/`, while the purchase orders sit under `/mnt/user/sinks/`, so both the paths and the date filter are worth checking.